# Design note: a transcript viewer for Claude API beta Messages content blocks

Our viewer renders each block in the `content` array of a beta `POST /v1/messages` response by switching on `type`. This note covers five block types.

**`container_upload`.** This is the response model for a file uploaded to the container. Its data field is `file_id`, so the viewer prints that identifier.

**`mcp_tool_use`.** The header line combines `server_name` with `name`, the name of the MCP tool. The `input` map is displayed as JSON, and `id` is stored.

**`mcp_tool_result`.** We show `tool_use_id` and highlight the row if `is_error` is true (its default is false). The renderer accepts a string `content` or an array of text and image blocks. Images come as `type: "image"` with a base64 image source. An omitted image is replaced by a `text` block, which needs no special path.

**`tool_search_tool_result`.** Alongside `tool_use_id`, `content` is either an error object or a `tool_search_tool_search_result`. For the latter we list the `tool_name` of each `tool_reference` in `tool_references`.

**`text_editor_code_execution_tool_result`.** Four variants exist for `content`: error, view result, create result and str_replace result. For `text_editor_code_execution_create_result` we display the boolean `is_file_update`.

```python
def headline(block):  # Python, parsed JSON
    kind = block["type"]
    if kind == "container_upload":
        return f"file {block['file_id']}"
    if kind == "mcp_tool_use":
        return f"{block['server_name']}: {block['name']}"
    if kind == "mcp_tool_result":
        return f"result, is_error={block['is_error']}"
    if kind in ("tool_search_tool_result",
                "text_editor_code_execution_tool_result"):
        return block["content"]["type"]
    return kind
```

The last two types use their inner `type` as the headline because that value tells success from failure.